A handful of stubborn bugs survive each week in an online-course platform's auto-patching agent, which uses Claude Opus 5.5 at its default effort, `medium`. The engineer's instinct is to jump to the frontier model, Claude Fable 5.2.

Raising effort, the Claude Platform setting that trades cost against intelligence, is worth testing first. On 463 problems of Anthropic's SWE-bench Pro subset (scores not comparable to the public leaderboard), Opus 5.5 solved 93.1% for $0.22 USD per solved task at its default. At `high` it solved 95.5% for $0.30 USD, and at `xhigh` 96.5% for $0.75 USD. Fable 5.2 at `high` solved 96.3% for $1.39 USD, so Opus 5.5 at `xhigh` was level with it for a little over half the cost.

She reruns her evals at `high` and `xhigh`. If they still fall short, she checks Fable 5.2's data retention requirements before trying it.